**When a federation rule spans several workspaces**

If a federation rule for Claude API Workload Identity Federation covers multiple workspaces, an EKS container must be given a workspace ID of the form `wrkspc_...`. It sits among the container's `env` entries in the Pod spec, next to three other IDs. The `fdrl_...` value belongs in `ANTHROPIC_FEDERATION_RULE_ID`, the organization's UUID in `ANTHROPIC_ORGANIZATION_ID`, and the `svac_...` value in `ANTHROPIC_SERVICE_ACCOUNT_ID`. The variable for the workspace is `ANTHROPIC_WORKSPACE_ID`.